The developer of a language tutoring chat uses the Anthropic Python SDK to show Claude's corrections as they are written. He knows the Claude Messages API can report failures such as `overloaded_error` in the middle of a streamed response, so he wrote a branch that watches for an event of type `error`. The branch never runs, even when a lesson breaks off.

It never runs because the SDK doesn't pass that event to application code. When the API sends an `error` event, an Anthropic SDK ends the stream, and the code reading the stream gets an error instead. His handling belongs around the reading loop:

```python
client = anthropic.Anthropic()

try:
    with client.messages.stream(
        model="claude-opus-5-6",
        max_tokens=1024,
        messages=[{"role": "user", "content": "Correct my Spanish: Yo es feliz."}],
    ) as stream:
        for text in stream.text_stream:
            print(text, end="", flush=True)
except Exception as error:
    print(f"Stream failed: {error}")
```